How much of Anthropic's own code does its model write? A business journalist preparing a piece on software productivity wants figures she can attribute to a named person. Sachin Malhotra gives them in his September 14, 2026 Anthropic article on scaling continuous integration (CI). He reported that Anthropic engineers on average shipped 8x as much code per quarter as they did from 2021-2025, and that Claude authored 80% of that code. Claude also played a large role in reviewing and approving pull requests (PRs), the proposed changes that are checked before merging. Malhotra uses these numbers to explain a shift in pressure: writing code is no longer the constraint, and once PR review speeds up, CI starts to feel the strain. The journalist should cite the figures as Malhotra's, as of that date.